An agent harness that shrinks its history often wants to keep the latest turns untouched, or to build the summary off to the side without stopping work. On models with preserved thinking, those patterns have an append-only form that leaves thinking in the retained turns valid. The Claude API offers it as a beta called on-demand compaction, identified as `compact-2026-09-04` and requested by adding this field:

```json
"compaction": {"type": "summarize"}
```

Claude Platform on AWS, Google Cloud Vertex AI, Microsoft Foundry and Claude in Amazon Bedrock (`bedrock-mantle`) also have the form, with supported models varying by platform.